# How to request daily activity summaries for a Claude Enterprise organization

The Claude API's Get Activity Summaries endpoint reports organization-wide activity (active users, seats, invites and adoption rates) for each day in a date range.

**1. Check access.** The organization must be on a Claude Enterprise plan, and the API key must have the `read:analytics` scope.

**2. Choose the first day.** `starting_date` is the required query parameter. Write it as a UTC date in YYYY-MM-DD format. That day is included in the results, and it cannot be earlier than 2026-01-01.

**3. Choose the end, or leave it out.** `ending_date` is optional, uses the same UTC format and is exclusive, so the named day is not returned. It can be at most today, and the whole range may span no more than 366 days. When you omit it, it defaults to the most recent available day + 1, which makes the final entry the most recent available day.

**4. Send the request.** This one covers January 15, 16 and 17:

```http
GET /v1/organizations/analytics/summaries?starting_date=2026-01-15&ending_date=2026-01-18
```

**5. Read the response.** It uses the `data` / `next_page` envelope shared by the other analytics list endpoints. The `data` array holds one entry per day, oldest first, so this request yields three entries.

**6. Identify each entry's day.** Every entry carries `starting_at` (inclusive) and `ending_at` (exclusive), both UTC midnight timestamps in RFC 3339 format. The first entry here has a `starting_at` of `2026-01-15T00:00:00Z` and an `ending_at` of `2026-01-16T00:00:00Z`. Label a row by its `starting_at`, because `ending_at` is already the start of the following day.